**A dashboard request with a short deadline**

Priya runs sales operations at a furniture distributor, and her director wants a regional revenue dashboard before Friday's review. Her company already does its reporting in Sigma, but she would rather describe what she wants in plain sentences than assemble every chart by hand. She wonders whether a Claude plugin covers this.

The Claude marketplace lists one called Sigma, made by Sigma Computing. Its listing describes the purpose this way: "Build finished Sigma dashboards and data apps from a conversation, connected to your Sigma organization." That fits Priya's situation in two respects. The input is a conversation, and the result is a finished dashboard or data app, with the plugin connected to her company's Sigma organization. The listing is also marked "Anthropic verified". Priya can find the plugin at claude.com/marketplace/plugins/sigma.